Reading an account, updating it, and changing which workspaces it belongs to are separate REST calls for a Workload Identity Federation service account (`svac_...`) in the Claude Admin API. An update uses `POST`, and removing a membership names the workspace in the path. Each call authenticates with an `org:admin` OAuth token.

| Task | Method | Path under `/v1/organizations` |
| --- | --- | --- |
| Read the account | `GET` | `/service_accounts/{service_account_id}` |
| Update the account | `POST` | `/service_accounts/{service_account_id}` |
| Manage explicit memberships | `GET`, `POST` | `/service_accounts/{service_account_id}/workspaces` |
| Remove a membership | `DELETE` | `/service_accounts/{service_account_id}/workspaces/{workspace_id}` |